`api.md` and `examples/` are two references that come with the source of the `anthropic` crate, Anthropic's official Rust SDK for the Claude API. After installation, Cargo keeps that source under `~/.cargo/registry/src/`. The `api.md` file lists every method in the SDK, and the `examples/` directory contains complete programs. Both matter because the SDK is in beta: its interface can change in a minor release, for example between 0.1 and 0.2, so a call written for one minor version is worth checking against the copy you have installed.